`amount` and `list_amount` are the two cost figures in each row of the Usage and Cost Analytics API's beta cost report by claude.ai project and project tag for Claude Enterprise. `amount` is the cost after discounts and before any credits. It is the one to use for charging departments, although it might not match your invoice. `list_amount` is the cost at list prices. On a seat-based Enterprise plan, usage that seats cover is left out of both.